Whether Claude is on in a Slack channel lies behind two removal failures in the beta Claude Tag API, open to Claude Enterprise organizations only. When the API can't read the settings that answer that question, it returns `503`; repeat the request. When the answer is yes, through a setting on the channel or one it inherits, switch Claude off at the channel rather than the workspace. That case returns `400` with the error code `slack_channel_enabled`. Neither response removes the channel.